**We run async tools on Claude Messages API message threads, with compaction and a server tool. Which setups should we expect to reject late results in particular?**

Both features create such a case. A late result is a result sent for an async call that was earlier reported as still running. Expect a 404 error with the code `thread_not_found` for a late result on a thread that starts at a `compaction` block. Expect the same error on a thread whose `tools` has a server tool, when the late result comes after a response that ended the turn.

In either case, replay the conversation from your own copy in a new create request with the result included. On some threads, each request with a later result returns the error again.